The README of the GitHub repository anthropics/devcontainer-features includes a command for publishing its Claude Code feature, the Dev Container Feature that installs the Claude Code CLI. The command runs through the dev container CLI (github.com/devcontainers/cli), passes `anthropics/devcontainer-features` after `-n`, and is written there as follows:

```bash
# Publish the feature
devcontainer feature publish -n anthropics/devcontainer-features .
```